A developer extending the Claude for Manufacturing plugin asks what happens to the day's numbers if publishing breaks partway through a run. The plugin's live-dashboard rules order the calls so that a failure loses as little as possible, and the order depends on whether the dashboard exists.

For an existing dashboard, the skill calls `read` on it, uses `query` to fetch the history, writes this run's records with `set`, and then computes and publishes. If the publish fails, the history is already stored and the next run renders it.

On the first run the order flips. The database belongs to the artifact, so there is nowhere to write until the artifact exists. The skill publishes first and then writes the records with `batch` against the new URL.